**Q: Once the fraud-detection crawl has a state's Medicaid index page open, how does it tell which links are the policy documents worth keeping?**

It goes by the labels on the page. `state-policy/CRAWL.md`, which directs the state Medicaid policy crawl in the fraud-detection skill of Anthropic's healthcare plugin (anthropics/healthcare), tells Claude to identify policy and billing-guideline documents by looking for six labels: "Provider Manual", "Policy Guidelines", "Billing Guidelines", "Coverage Policy", "Clinical Coverage" and "Provider Handbook". Per-specialty PDFs are on the list of things to look for as well. Claude does this while reading the state's index page in Chrome, and the documents it identifies become entries in the `docs` array of that state's `<state>.json` config.